Sofia's property-management app asks Claude whether a repair request is urgent. The dispatcher glances at the first line and ignores the long write-up below it, but still waits for all of it to load.

The simplest fix on the Claude API is prompting for a shorter answer. Outlining the output shape, ideally with an example, keeps the model from over-narrating its way to the answer. The Claude Cookbook on latency optimization (November 2, 2026) appended the shape to the system prompt and recommended asking for one wherever the model writes more than anyone reads. In Python, Sofia's version could be:

```python
base_system = "You triage repair requests."
two_lines = "DECISION: <urgent or routine>\nREASON: <one sentence>"
shaped = f"{base_system}\n\nRespond in exactly two lines and nothing else:\n{two_lines}"
```

She passes `shaped` as `system`. A shorter requested answer also shortens the reasoning, so she should check that decisions stay accurate.